**Troubleshooting: a directory listing and the skill manifest disagree**

*Applies to MCP hosts implementing SEP-2640, the Skills Extension (Final, created 2026-04-23), with skills whose entry carries a `resources` manifest.*

The manifest is the file list in the skill entry that the host got from `skills/list` or `skills/get`. The method `resources/directory/read` reports what a directory holds on the server now.

**Symptom A: the directory result shows a file that the manifest lacks.** The server added the file after the host obtained its entry. While acting under the held entry, the host MUST NOT read that file and MUST NOT surface it to the model as a file of the skill. An unlisted file counts as a verification failure, exactly as a digest mismatch does.

*Fix:* refresh the entry.

```json
{
  "jsonrpc": "2.0",
  "id": 5,
  "method": "skills/get",
  "params": { "uri": "skill://pdf-processing/SKILL.md" }
}
```

The refreshed entry has a different `resources` set, so any persisted content-bound approval is revoked and has to be obtained again. The new file is readable only under the refreshed entry. Hosts SHOULD show this to the user as a changed skill that needs re-approval, not as a read error.

**Symptom B: the manifest names a file that the directory result omits.** The server has stopped serving that file, and reading it will fail. The same `skills/get` refresh is the recovery.

**Why the host cannot compare versions first.** The extension defines no shared version or cache token linking a directory result to an entry. The directory read is a live observation that can be ahead of the manifest or behind it. The manifest decides what is readable under the current approval, and hosts MUST NOT use a directory result to extend it.